Halfway through a send, the events officer at a museum notices that her Poptin email gives the wrong date for an exhibition opening. She needs to halt it now, find out exactly where it stands, and be sure that it does not start going out again by mistake while she decides what to do.

The `control-poptin-campaign-delivery` skill covers this. It is part of Email Campaigns - Automations.app, an instruction-only plugin on the Claude marketplace for which Poptin is connected separately. The skill works on an existing Poptin campaign and offers four actions: inspect, pause, resume and delete.

Its description adds a safeguard: these actions are to be done without confusing the campaign's state or continuing delivery by accident. For the events officer, that means pausing and inspecting the campaign first, then choosing deliberately between resuming it and deleting it.